**Decision guide: when the canva-creator skill hands the choice to the owner**

The canva-creator skill in Anthropic's small-business plugin identifies situations in which Claude should pause or redirect instead of continuing to generate Canva designs. Its gotchas file describes these four.

**Has the calendar been approved?** If not, no Canva API call goes out. At this stop, called Checkpoint 1, Claude shows the calendar table and waits for the owner's explicit "looks good". Generating 10+ designs costs API calls, time and attention, and all of it is discarded if dates, channels or a theme turn out wrong.

**Does the template have more image slots than the brief has photos?** Claude builds the manifest slot by slot, not one row per design, and states the gap:

```
The "3-product carousel" template has 3 image slots. The brief gave me
1 photo. How should I fill the other 2?

1. Reuse the same photo across all 3 slots
2. I'll send you 2 more photos
3. Pick a single-image template
```

Generation waits until the owner picks an option.

**Did Canva's quota run out mid-campaign?** Retrying in a loop leaves the owner blocked. Claude should stop, show what has been finished, and ask whether to drop to single candidates per row, pause for an hour, or go on to captions with the completed designs.

**Did the owner ask for a Canva version of an email?** The answer is a redirect, worded in the file as: "This skill keeps emails as text-only because the Canva email path produces placeholder graphics. If you want a Canva-designed email, build it directly in Canva and I can help you write the copy here."